Mei-Lin, a backend developer at a travel startup, wrote a parser that loops over the response after requesting her organization's key configs from Anthropic. It breaks on the first iteration, because she assumed the body was a bare list.

The Claude API's List External Keys endpoint, `GET /v1/organizations/external_keys`, returns an object with two fields. The first, `data`, is an array of `ExternalKey` objects, one for each external key config on that page. The second, `next_page`, is a string or null. With the array's contents removed for brevity, the outer shape looks like this:

```json
{
  "data": [],
  "next_page": null
}
```

Mei-Lin changes her loop to iterate over `data`. She also types `next_page` as nullable: a string is the cursor to pass as `?page=` for the next page, and null means there are no more results.